# Design note: a per-team skill adoption report

This report shows skill usage by team for a Claude Enterprise organization in which each team is an RBAC group. It reads from the Claude API's beta endpoint `GET /v1/organizations/analytics/skills` with a key scoped to `read:analytics`.

## All teams in one query

```http
GET /v1/organizations/analytics/skills?starting_date=2026-03-01&ending_date=2026-04-01&group_by[]=rbac_group_id
```

`group_by[]` accepts `product`, `rbac_group_id` and `user_id`, takes up to 100 entries, and answers an unsupported dimension with 400. Each grouped row carries the requested dimension value as an additional field. Paging uses `next_page`, the same as for ungrouped results.

## No totals built from team rows

A user is attributed to every group held at any point during each covered UTC day. Someone in two groups, or someone moved between groups mid-day, appears under both. The rows are therefore not an exclusive partition and can add up to more than the org-level total. The report takes its organization total from an ungrouped request and avoids percent-of-whole charts.

## Single-team view

The drill-down sends `filter[]=rbac_group_id:{id}`. Either the tagged `rbac_group_...` id, as emitted in responses and by the spend-limits API, or the bare group UUID works. Matching follows time-of-usage attribution: holding the group at any moment of a covered UTC day is enough.

## Monthly values

`starting_date` enables rollup mode, which aggregates each row over the range. Addable counters arrive summed across days. Distinct counts are never summed where that could double-count; by field, they are recomputed exactly over the window, approximate (typical error under 2%), null, or, for creation-event counts with non-overlapping daily values, an exact sum. The report must therefore render nulls and label approximate fields.